Verifying the HMAC signature on a Zoom webhook payload takes a secret, and that secret needs a name in the application's `.env` file. The webhooks skill of the Zoom plugin for Claude, a partner-built plugin kept in the anthropics/knowledge-work-plugins GitHub repository, treats this setting as required and gives it the standard name `ZOOM_WEBHOOK_SECRET`.